**Design note: labelled terminal output for streamed reasoning and answers**

*Goal.* A TypeScript command-line tool built on the Claude API should show the model's thinking summary and its answer under separate headings as the response streams.

*Request.* The tool calls `client.messages.stream()` with `claude-opus-5-6` and `max_tokens: 64000`, asks for summarized thinking, and consumes the result using `for await`.

*Headings.* These are driven by `content_block_start`, the event that marks the opening of a content block. Its `event.content_block.type` reports `"thinking"` or `"text"` before that block's deltas come in, so the label can be printed first.

*Bodies.* These come from `content_block_delta` events, routed on `event.delta.type`.

```typescript
const stream = client.messages.stream({
  model: "claude-opus-5-6",
  max_tokens: 64000,
  thinking: { type: "adaptive", display: "summarized" },
  messages: [{ role: "user", content: "Analyze this problem" }],
});

for await (const event of stream) {
  if (event.type === "content_block_start") {
    if (event.content_block.type === "thinking") console.log("\n[Thinking...]");
    if (event.content_block.type === "text") console.log("\n[Response:]");
  } else if (event.type === "content_block_delta") {
    if (event.delta.type === "thinking_delta")
      process.stdout.write(event.delta.thinking);
    if (event.delta.type === "text_delta")
      process.stdout.write(event.delta.text);
  }
}
```

*Timing.* With Claude Opus 5.6, and likewise Claude Sonnet 5.6, the summary for a thinking block is held until that block completes. The interface therefore should not promise a running commentary while the model reasons, and the area under "[Thinking...]" fills in when the block is done.

*Why `thinking` is spelled out.* Claude Opus 5.6 would think adaptively with the parameter omitted, but `display` would then stay at its default of omitted and the thinking text would be empty. The explicit object exists to carry `display: "summarized"`.